An Organization Admin onboarding an Enterprise Frontier Safeguards (EFS) customer in the Claude Console should first ask whether that customer buys API access from the platform. If so, the user profile has to be created with the API. Otherwise, creating and marking the profile works in either the Console or the API. The limit comes from one field that the Console has no way to set: `access_type`, written `accessType` in Java and PHP and `AccessType` in C# and Go.